**What are the main ways to hook an AI agent up to outside systems, and what really separates them?**

Anthropic's article "Building agents that reach production systems with MCP," published April 22, 2026, says teams tend to converge on three approaches: direct API calls, command-line interfaces (CLIs), and the Model Context Protocol (MCP). Each makes sense somewhere, depending on what is being built. According to the article, the key distinction is whether a common layer sits between agents and services, and how far that layer reaches. Direct API calls have no common layer, a CLI provides a thin one, and MCP provides it as a protocol.